Every slot is taken at a digital-signage company: 1,000 venue networks are permitted to reach Claude, and 80 venues are about to get new addresses. The developer plans to add the 80 new entries, move the traffic and delete the old ones, but the first step can't be saved.

A Claude IP allowlist holds 1,000 ranges, so a full list has no room for old and replacement ranges side by side. Growing past the limit through the Admin API's IP allowlist endpoint (beta, header `anthropic-beta: admin-ip-allowlist-2026-10-22`) returns 400 `ip_allowlist_too_many_ranges`.

Space has to be freed first, in either of two ways. The developer can remove ranges that nothing uses, such as those of closed venues, or combine several ranges into one broader range, up to `/8` for IPv4 or `/32` for IPv6. Once 80 slots are open, the new ranges fit next to the old ones.